`context.addAssistantMessage(text)` injects generated content into the chat from an action handler, the TypeScript function that runs a one-click action in the email-agent demo (`anthropics/claude-agent-sdk-demos`). The CEO summary template calls it to post the AI summary. The same handler also returns `summary`, `emailCount` and `weeksBack` in the `data` field of its `ActionResult`.

```typescript
context.addAssistantMessage(`📊 **CEO Weekly Updates Summary (Last ${weeksBack} weeks)**\n\n${summary}`);

return {
  success: true,
  message: `Summarized ${emails.length} CEO weekly updates from the last ${weeksBack} weeks`,
  data: { summary, emailCount: emails.length, weeksBack }
};
```